How long will conversation records sit in the bucket? A product manager for a car-rental help bot asks, and the developer proposes 90 days with removal at the exact hour.

Neither is possible in the Amazon S3 CloudFormation template for Enterprise Frontier Safeguards (EFS) on Claude Platform. `TranscriptsExpiryDays` sets when a transcript expires. It accepts whole numbers from 1 to 28 and defaults to 28, and the default should stay unless Anthropic gives another number. Review summaries expire after the same number of days, or after `ReviewExpiryDays` (the expiry for review files) when that is shorter.

Expiry is not immediate removal. An expired file first becomes a noncurrent version, and that version expires 3 days later. S3 rounds each step up to the next midnight UTC and removes expired data in the background, so actual removal can lag behind those numbers.